**The direct-application process for end-customer ZDR**

The process titled "Let end customers apply for zero data retention" replaces the eligibility check that a company on Claude Platform would otherwise run on its own customers ("end customers"). It applies under one condition: Anthropic has told the company that its end customers apply to Anthropic directly. A company in that position follows this process and doesn't get Anthropic's eligibility list for zero data retention (ZDR).